Mechanics use a repair-manual assistant on tablets in an underground garage. Sometimes a fresh question starts streaming from `claude-haiku-5-5` and the link dies. The app then searches the partial stream for something that would let it pick the answer up, and finds nothing.

Nothing is there to find. The app has Resumable Messages enabled, a Claude API beta (header `resumption-2026-10-08`) that continues an unfinished turn with a resumption token, and the token is delivered only at the end of a response. A turn's first request that loses its connection never got that far, so it can't be resumed. Handle it with the error recovery steps for streaming messages.

A later, resuming request is a different case. The app already holds a token for it, so when its response never arrives, the app sends it again with the same token.